The DirectBooker plugin for Claude, which is used to find hotels and book them direct, provides seven tools. Its Claude marketplace listing names them in this order:

- `hotel-search`
- `hotel-details`
- `hotel-availability-lowest-direct-rate`
- `hotel-lookup-by-name-and-coordinates`
- `hotel-lookup-by-google-place-id`
- `hotel-photos`
- `create-context`

Six of the tool names begin with the prefix `hotel-`, and `create-context` is the only one that does not.